Including the `agent_toolset_20260401` toolset normally brings `web_search` and `web_fetch` with it, but Amazon Bedrock is an exception: Claude Managed Agents, in beta on that platform, offers neither tool there. A Bedrock agent can still search the web by another route. It goes through Amazon Bedrock AgentCore Gateway and uses AWS's Web Search Tool.